**A plugin ending in `@synced` appeared in my Claude Code. What is it, and why didn't disabling it do anything?**

The `@synced` origin means that you or your organization turned the plugin on for your claude.ai account, and Claude Code then downloaded it. Such a plugin is on by default. Two things normally turn it off: the manifest setting `defaultEnabled: false`, where that applies, or a settings file setting `"<name>@synced": false`. The exception may explain your case. If your organization marks the plugin as required, disabling it yourself has no effect. If it isn't required and you disabled it outside the `/plugin` panel, run `/reload-plugins` or start a new session.